**Code review: model ID constants for the most capable Claude models**

A pull request adds this Python module to a service that calls the Claude API and currently runs on a different Claude model:

```python
OPUS = "claude-opus-5-6"
FABLE = "claude-fable-5-2"
MYTHOS = "claude-mythos-5-2"

DEFAULT_MODEL = MYTHOS  # strongest option
```

**Comment 1: the IDs are correct.** They match Claude Opus 5.6, Claude Fable 5.2, and Claude Mythos 5.2.

**Comment 2: the inline comment is misleading.** Claude Mythos 5.2 is not stronger than Claude Fable 5.2, because the two have the same capabilities. The difference is access. Only organizations verified through Anthropic's verification programs, such as the Cyber Verification Program, can use Claude Mythos 5.2. Claude Fable 5.2 is Anthropic's most capable model open to all customers, built for demanding reasoning and long-horizon agentic work.

**Comment 3: reconsider the default.** Most workloads start with Claude Opus 5.6, which is built for long-running agentic coding and knowledge work. Claude Fable 5.2 is the starting point when a job needs the highest available capability, such as multistep deep research or agent sessions that run for hours. Suggested change:

```python
DEFAULT_MODEL = OPUS
```

**Comment 4: account for thinking.** Adaptive thinking is always on for Claude Opus 5.6, Claude Fable 5.2, and Claude Mythos 5.2. No choice among these three constants gives you a model that runs without it.

**Comment 5: do the checks before merging.** This service has existing code, so read the migration guide for the target model and look for its breaking changes. One more check applies only to organizations that have a zero data retention (ZDR) arrangement: they should review the model's data retention requirements before using it.